A school timetabling system predates its Claude integration and sends every outbound request through one hand-written Python networking helper, with no Anthropic SDK involved. The team already traces its scheduling steps with OpenTelemetry and wants Claude's side of each request attached to them.

For Claude API calls made over raw HTTP or through another client, the connection is made by injecting the active span's trace context into the request headers. A span is the record of one operation, and its trace context identifies it so that API spans can link to it. In Python, `TraceContextTextMapPropagator().inject(headers)` adds the `traceparent` header for whichever span is active.

```python
from opentelemetry import trace
from opentelemetry.trace.propagation.tracecontext import TraceContextTextMapPropagator

tracer = trace.get_tracer("my-service")

with tracer.start_as_current_span("explain_clashes"):
    TraceContextTextMapPropagator().inject(headers)  # adds traceparent
    # send the request with these headers
```

`headers` is the dict of request headers that the helper already builds for the Claude API.